**Q: We have a short list of standard answers for our Slack help channel. I figured Claude Tag would need Google Drive connected to use it. True?**

Not for a short list. Open the channel's Configure page and put your standing guidance in the **Channel instructions** field. That field needs no connection, and a short runbook (your team's settled answers) can go into it whole.

**Channel instructions** is where you tell Claude Tag to answer from a runbook, and the instruction reaches every new session in the channel. A connection such as Google Drive comes into play only when the runbook stays in a separate document that Claude has to read.